**Q: I just started poking at the Zoom plugin for Claude and noticed a rivet-sdk skill. Where did its information about Rivet actually come from?**

The skill keeps a source map, the file `partner-built/zoom-plugin/skills/rivet-sdk/references/source-map.md` in Anthropic's knowledge-work-plugins GitHub repository, and it lists two bodies of crawled documentation. The first is Zoom's Rivet JavaScript docs from developers.zoom.us: a top-level `javascript.md` plus pages on getting started, authorization, APIs and events, configuration options, deployment and event shortcuts. The second is a TypeDoc crawl of zoom.github.io/rivet-javascript. Both are listed as local copies under `tools/zoom-crawler/raw-docs/`. The authorization page, for example, appears at this path:

```
tools/zoom-crawler/raw-docs/developers.zoom.us/docs/rivet/javascript/authorization.md
```